**A line under your answer names a thread**

After you respond to a thread's question in a Cowork project, you may see no new message from Claude, only a line beneath your answer identifying the thread that is working on it. That means Claude relayed the answer and had nothing further to say. It happens when you reply in the project's chat, with the project coordinator turned on by an organization that runs Claude Desktop with its own model provider.